`sandbox.credentials` in Claude Code can deny a file and an environment variable in one block. This example hides the PostgreSQL password file and removes `GITHUB_TOKEN` from sandboxed commands:

```json
{
  "sandbox": {
    "credentials": {
      "files": [{ "path": "~/.pgpass", "mode": "deny" }],
      "envVars": [{ "name": "GITHUB_TOKEN", "mode": "deny" }]
    }
  }
}
```

The `deny` protection for files is part of the filesystem layer, so it doesn't apply when you disable filesystem isolation with `sandbox.filesystem.disabled`. Entries in `envVars` still apply in that case.